Slow joins in the Zoom Meeting SDK Web have three listed causes in the Zoom plugin's common-issues guide (anthropics/knowledge-work-plugins). For an oversized bundle, split the code and lazy load the SDK. For network latency, serve China users from the China CDN or self-host assets through `assetPath`. For WASM (WebAssembly) that was not preloaded, run two calls ahead of the user's click on join: `ZoomMtg.preLoadWasm()` and `ZoomMtg.prepareWebSDK()`.

```javascript
ZoomMtg.preLoadWasm();
ZoomMtg.prepareWebSDK();
```